**Q: How do I show at the top of an html-plan page how big the change is? Should I put the number of open decisions there too?**

Use the `doc-changes` element, placed in the `<header>` after the `h1`:

```html
<doc-changes new="5" changed="4" deleted="1"></doc-changes>
```

That renders like a diff stat: “Proposed · 10 files · +5 new · ~4 changed · −1 deleted”. The numbers count files only. Leave out any attribute whose value is zero, so a plan that deletes no files has no `deleted` attribute. As for decisions, do not write their number in `doc-changes`. The html-plan page counts decisions itself.